**Side by side: `create` and `stream` with cache diagnostics in Python**

Both call styles in the Python SDK accept the same `diagnostics` argument, which asks the Claude API to compare a request with the previous one and report why the prompt cache may have missed. Start with a shared first turn:

```python
client = anthropic.Anthropic()
SYSTEM = "You answer from this manual. <document>...</document>"

r1 = client.beta.messages.create(
    model="claude-opus-5-6",
    max_tokens=1024,
    cache_control={"type": "ephemeral"},
    system=SYSTEM,
    messages=[{"role": "user", "content": "How do I install it?"}],
    diagnostics={"previous_message_id": None},
)

history = [
    {"role": "user", "content": "How do I install it?"},
    {"role": "assistant", "content": r1.content},
    {"role": "user", "content": "How do I update it?"},
]
```

Without streaming, turn 2 repeats the call with the longer history and `r1.id`:

```python
r2 = client.beta.messages.create(
    model="claude-opus-5-6",
    max_tokens=1024,
    cache_control={"type": "ephemeral"},
    system=SYSTEM,
    messages=history,
    diagnostics={"previous_message_id": r1.id},
)
```

With streaming, the whole `diagnostics` field arrives on the `message_start` event, and the final message exposes it:

```python
with client.beta.messages.stream(
    model="claude-opus-5-6",
    max_tokens=1024,
    cache_control={"type": "ephemeral"},
    system=SYSTEM,
    messages=history,
    diagnostics={"previous_message_id": r1.id},
) as stream:
    for text in stream.text_stream:
        print(text, end="", flush=True)
    r2 = stream.get_final_message()
```

Either way, the result is at `r2.diagnostics`.

To try another model, put the same ID in both turns, because the model is one of the things the comparison covers. Besides claude-opus-5-6, the supported Opus IDs are claude-opus-5-5, claude-opus-5, claude-opus-4-8, claude-opus-4-7, claude-opus-4-6 and claude-opus-4-5-20251101. Sonnet support covers claude-sonnet-5-6, claude-sonnet-5-5, claude-sonnet-5 and claude-sonnet-4-6, and Haiku support covers claude-haiku-5-5 and claude-haiku-4-5-20251001. The feature also works with claude-mythos-5-2, claude-mythos-5-1, claude-mythos-5, claude-mythos-preview, claude-fable-5-2, claude-fable-5-1 and claude-fable-5.